**`ant apply --force` after a pause or unpause**

`--force` is what `ant apply` requires, starting with Anthropic CLI version 2.18.0, for a Managed Agents deployment that has been paused or unpaused since it was last applied. A pause made by the server after a failed run counts as well. Before every such use, confirm that nobody made other changes to the resources. A coding agent running the command leaves that check to the user and adds the flag only after a go-ahead.

```sh
ant apply --force deployments/nightly.md
```